A human resources partner is arranging the farewell for a programmer who has looked after the warehouse system for decades, and she learns that nobody else knows how it works. Younger developers admit they build around it and never change it. Anthropic's code modernization playbook places this situation at the Ad hoc level, the first of four levels in its example modernization maturity model. According to the playbook, an Ad hoc organization has no documentation, no test suites and no transition plans, and its knowledge lives solely in the heads of retiring experts. The developers' habit has a cost too: technical debt compounds as teams add workarounds to avoid touching the core legacy code. Asking whether documentation, tests or a transition plan exist tells her whether the description applies.